An engineer at a produce distributor has two audiences for one weather lookup: the language model, which needs readable sentences, and a routing application, which needs clean fields. His workaround is two nearly identical tools, one returning prose and the other returning JSON as a string.

One Model Context Protocol (MCP) tool can serve both. In the Ruby MCP SDK (1.6.0 or higher), a tool that declares an output schema, the expected shape of its result, returns text and structured data in a single response:

```ruby
MCP::Tool::Response.new(
  [{ type: "text", text: text }],
  structured_content: { alerts: alerts }
)
```

The first argument is the `content`, which holds text for the model to read. The `structured_content:` keyword holds the same data as JSON for applications to use directly, and it must match the output schema. This example is from the weather tutorial's `get_alerts` tool, where `alerts` is the array of warnings and `text` is their formatted version.